A school administration product has instructions that help Claude fill in enrollment PDFs, yet the instructions rarely get picked up when staff ask for that job. They are packaged as an Agent Skill, and the `description` in the `SKILL.md` frontmatter reads "Helps with paperwork."

At startup only each Skill's name and description are pre-loaded, and `SKILL.md` itself is read once the Skill becomes relevant. A good description is therefore specific and includes key terms. It also states two things: what the Skill does and when to use it.

```yaml
description: Fills in student enrollment PDF forms from a spreadsheet. Use when a user mentions enrollment forms, PDF fields or new student records.
```

The first sentence covers the what, and the second covers the when. Terms such as "enrollment" and "PDF" match the words staff actually type.